**Owner control over thumbs up / thumbs down feedback (Claude Team and Enterprise plans)**

Primary Owner and Owner are roles in an organization on a Claude Team or Enterprise plan. Among the things a person in either role can manage is whether the organization's members are able to submit feedback to Anthropic. The feedback in question is the thumbs up / thumbs down rating. This ability is controlled at the organization level through a setting called "Rate chats", which either role can change.